**Template: the revocation request you send to an Owner**

When one install (a cluster or host running the tunnel stack) leaves a Claude Enterprise MCP tunnel, an Owner performs the revocations. Send a request like this one after the install is stopped.

> **Subject:** Revocations for the stopped install `<name>`
>
> **Tokens.** On the tunnel's page, please find these by name and revoke them: the connect token `<token name>`, which is this install's own, and the setup token `<token name>` that it got.
>
> **Do not revoke:** `<shared connect token, if any>`. Another install uses it, and I will replace it there after the last removal step.
>
> **Certificate authorities (CAs).** Under **Certificates**, please match and revoke only these fingerprints: `<list>`.

**Checking the CA list before you send it**

The list comes from the fingerprint record that you made at the start. That record must have covered every install of the tunnel, including stopped ones and any that share a cluster or host. Each fingerprint must have been printed with the install's own name and cluster context on Helm, or from its own deployment directory on Docker Compose.

A fingerprint may be listed only if all three statements are true:

1. It belongs to the departing install.
2. It was not recorded for any remaining install or added host.
3. It is not a new CA that a remaining install or added host still has to move to.

A wrong entry takes effect at once. Requests fail immediately on every install that still uses a revoked CA, and they keep failing until an Owner adds the CA again or you replace it.